A platform engineer at a logistics company keeps a spreadsheet of what Claude should be able to reach from the dispatch team's Slack channel: two code repositories, a credential, a few web domains and a connector. He would like that collection to exist as one named thing.

Claude Tag has this concept, called a Bundle. In the beta Claude Tag organization API, part of the Claude API, it appears as the `BetaClaudeTagBundle` object. A Bundle is a named set of access that Claude can use in a Slack channel or a Slack workspace, and it covers five kinds of access: connectors, Plugins, repositories, credentials, and domains.

He can create and edit the Bundle in claude.ai or through the API, where `POST /v1/organizations/claude_tag/bundles/{bundle_id}` changes its name, description, or instructions. Changing its connectors or deleting it is possible only in claude.ai.